**Session finished, but its memory directory is still on disk**

*The worker wasn't killed. Normally `/mnt/memory/<store>` disappears afterward, and this time it stayed, with files in it.*

Check for the marker file. Every memory store directory in a self-hosted Claude Managed Agents sandbox (beta) holds a file called `.anthropic-memory-store`, which ties the directory to its store. If that marker is missing or has been altered while the directory still contains files, the worker does two things differently: it doesn't sync the directory, and it doesn't remove it when it finishes with the session.

So the leftover files may include changes that never reached the store. Leave the marker in place and unmodified, including in any cleanup that your scripts or the agent's shell commands run.